`switched_off` is a value of `edr_outcome_kind` on Claude Desktop's failed EDR (endpoint detection and response) install event. It means that Anthropic switched the integration off. A fully third-party deployment has no such switch. When the reason is `vendor_blocked`, the `edr_vendor_id` attribute holds the vendor that the organization named in `workspaceVmEdrVendorId`, a setting called `coworkEDRIntegrationVendor` before Claude Desktop 19.28495.0.